# Troubleshooting: My Client Does Not Find an Installed Agent Skill

**Symptom.** You are building Agent Skills support into a locally-running AI agent, and a skill that exists on disk is missing after discovery, the startup scan for available skills.

**Check 1: The file name and layout.** An agent discovers subdirectories of a skills directory that contain a file named exactly `SKILL.md`. A path like `~/.agents/skills/pdf-processing/SKILL.md` qualifies. A loose file such as `~/.agents/skills/README.md` does not, since it is not a skill directory.

**Check 2: Whether another client installed it.** The Agent Skills specification defines what goes inside a skill directory but does not mandate where that directory lives. The widely adopted convention for sharing between clients is `.agents/skills/`. Scanning it makes skills installed by other compliant clients visible to yours automatically, and the reverse holds too. If you scan only your native locations, `<project>/.<your-client>/skills/` and `~/.<your-client>/skills/`, consider adding `<project>/.agents/skills/` and `~/.agents/skills/` so that each scope has both kinds of directory.

**Check 3: Whether it sits in `.claude/skills/`.** Many existing skills are installed there, so some implementations scan that directory at both project level and user level for pragmatic compatibility.

**Check 4: Whether it sits higher in the repository.** In a monorepo, the skill may be in a parent of the working directory. Ancestor directories up to the git root are an additional location you can scan.

**Check 5: Other locations.** XDG config directories and user-configured paths are further places that an agent can include in its scan.